# Worked example: overriding and stopping an inherited connector in Claude for Government

A tenant administrator in Claude for Government adds a connector named `agency-search`, which links Claude to a Model Context Protocol (MCP) server offering search tools. On the tenant Config page, the administrator selects **May set their own value**. The alternative, **Must use this value**, would have stopped organizations and groups from adding connectors or replacing this one.

Two organizations inherit `agency-search` and want something different. What follows is possible only while no level above them has locked the **Connectors** card.

**Organization A wants a different server.** Its owner clicks **Add connector** and creates a connector also named `agency-search`. None of the tenant entry's details carry over, nor does its stored secret, so the owner enters the server address, the authentication, and the tool policy (which tools members may use) from scratch.

**Organization B doesn't want the connector at all.** An inherited connector cannot be removed. The owner instead adds one named `agency-search` and ticks no products under **Apply to**.

**Result.** When a name exists at several levels, each member receives only the entry from the most specific level that applies to them, and that entry replaces the rest as a whole: address, authentication, products, and tool policy together.

| Member | Entry that applies | Outcome |
|---|---|---|
| In Organization A | A's `agency-search` | A's server, authentication, products, and tool policy |
| In Organization B | B's `agency-search` | Delivered to no products |
| In an organization with no override | Tenant's `agency-search` | The tenant's original settings |